Dele administers software for an architecture practice. A project lead has connected Claude to the firm's Box account and reports that she can't get a binary file uploaded. She also asks whether the connection changes who may open which folders.

Both answers lie in how the Box connector for Claude is governed. Existing Box permissions and governance controls apply when Claude uses the connector, so the access rules the firm has already set in Box remain in force. Administrators also manage which tools are available. Binary file uploads and downloads carry a specific condition: an administrator has to enable the relevant Box MCP Server tools. Dele's first step is to check whether those tools are enabled and, if the firm wants these transfers, to turn them on.